A sales planning tool lets managers ask Claude about an uploaded quarterly report. The developer has been labeling the file inside the question text and adding "cite the document" to every prompt.

The Messages API has fields for both on the `document` content block, the block that references a Files API upload by `file_id`. `"title"` gives the document a name, such as `"Q4 Report"`. `"citations": {"enabled": True}` enables citations. Both fields are optional, so a block can include either or neither. With the Anthropic Python SDK 0.124.0 or later:

```python
import anthropic
from pathlib import Path

client = anthropic.Anthropic()
uploaded = client.files.upload(file=Path("report.pdf"))

document_block = {
    "type": "document",
    "source": {"type": "file", "file_id": uploaded.id},
    "title": "Q4 Report",
    "citations": {"enabled": True},
}
```

The two fields sit beside `source`, at the top level of the block. The block goes in the user message's `content` list for `client.messages.create`, next to the `text` block with the question.